**Q: I'm reading about Canopy, the project tracker from Anthropic's re:Invent 2025 coding agent demo. Burndown and velocity I expected, but what other reports does it call for? I'd love something that shows where work piles up.**

The build plan in the archived `anthropics/riv2025-long-horizon-coding-agent-demo` repository adds three more reports to Canopy's dashboard. The one you want is cumulative flow, an area chart of status over time, stacked by status category, that shows bottlenecks visually.

A sprint report lists completed issues, issues not completed (carried over), issues added during the sprint and issues removed during it, along with a commitment accuracy percentage. Pie charts break issues down by type, priority, assignee and label, and clicking a slice filters the board.